**What does `requires_action` mean in Claude Managed Agents? Should I wait it out?**

Waiting won't clear it, because the agent is waiting on you. The launch-your-agent Claude Code skill's troubleshooting list says that `requires_action` means the agent needs one of two things from the caller: a tool confirmation or a custom tool result. To find out which, read the last events. Then answer with what they ask for, either by responding to the confirmation or by supplying the result of the custom tool. The skill's own instruction is short: "Read the last events and answer."